**Asking an MCP server to report when its tools change**

To be told when a server's set of tools changes, a client speaking Model Context Protocol (MCP) version 2026-07-28 sends one JSON-RPC request with two parts in `params`. The filter part, `notifications`, contains `"toolsListChanged": true`. The metadata part, `_meta`, gives the protocol version, a client name and version (here `example-client` 1.0.0), and the client's capabilities (here `elicitation`). The method that carries both parts is `subscriptions/listen`:

```json
{"jsonrpc": "2.0", "id": 4, "method": "subscriptions/listen", "params": {"_meta": {"io.modelcontextprotocol/protocolVersion": "2026-07-28", "io.modelcontextprotocol/clientInfo": {"name": "example-client", "version": "1.0.0"}, "io.modelcontextprotocol/clientCapabilities": {"elicitation": {}}}, "notifications": {"toolsListChanged": true}}}
```